Sample code handed to a developer at a parcel-locker company names an Opus model, but her team has standardized on Sonnet and Haiku and she needs to know whether an autonomous fault-report sorter can use them. Claude Managed Agents, in beta, supports both families. The four Sonnet IDs are `claude-sonnet-5-6`, `claude-sonnet-5-5`, `claude-sonnet-5` and `claude-sonnet-4-6`. The two Haiku IDs are `claude-haiku-5-5` and `claude-haiku-4-5-20251001`, the second with its date suffix. The model is part of the agent definition, alongside the system prompt, tools, MCP servers and skills. In the Python SDK she sets it through the `model` argument of `client.beta.agents.create`, so swapping the sample's `model="claude-opus-5-6"` for `model="claude-sonnet-5-6"` or `model="claude-haiku-5-5"` selects a supported model from her team's preferred families.